**Placeholder credentials `${ZOOM_API_KEY}` and `${ZOOM_API_SECRET}`**

`${ZOOM_API_KEY}` and `${ZOOM_API_SECRET}` are examples of placeholder values that the Scribe runbook in the partner-built Zoom plugin for Claude says to reject during its credential check. The reason it gives is that such values can make a naive health check look configured while every real call to Zoom Scribe still fails. Confirming credentials for a Scribe integration therefore includes refusing these placeholder strings instead of counting them as real credentials.